**The `claude.ai sync` label and look-alike names**

The `claude.ai sync` label in Claude Code marks skills downloaded from a user's claude.ai account, and it is the way to tell such a skill apart from one with a look-alike name. Claude Code counts a name that differs only by a look-alike letter from another alphabet as a different name. The label appears in the `/skills` menu and in `/context`, which both group synced skills under it.